**Q: Our history is supposed to be append-only, so a mismatch would be a defect. Still, wouldn't silently continuing be friendlier to users on Claude Fable 5.2?**

In your situation, leave `thinking.block_binding.prefix_mismatch_behavior` at its default, `"error"`. The setting governs what happens when Claude Fable 5.2's prefix check finds that `system`, `tools` or earlier messages changed before thinking blocks were sent back. If that can only mean a bug in your code, the default is the right production value, and the request returns a 400 error.

The alternative, `"drop_block"`, discards the affected blocks and continues without that reasoning. It requires the `thinking-binding-controls-2026-08-01` beta header and is meant for the period while you fix the edit. It isn't a long-term setting, since dropped blocks can raise output tokens.